`worker.run()` on a Python `EnvironmentWorker` for self-hosted Claude Managed Agents (beta) runs here as an asyncio task that `SIGINT` or `SIGTERM` cancels. The worker syncs memory stores at most every 10 seconds and only logs deletions. Create `/workspace` before starting it.

```python
import asyncio
import contextlib
import os
import signal
from anthropic import AsyncAnthropic
from anthropic.lib.environments import EnvironmentWorker


async def main() -> None:
    environment_key = os.environ["ANTHROPIC_ENVIRONMENT_KEY"]
    environment_id = os.environ["ANTHROPIC_ENVIRONMENT_ID"]
    async with AsyncAnthropic(auth_token=environment_key) as client:
        worker = EnvironmentWorker(
            client,
            environment_id=environment_id,
            environment_key=environment_key,
            workdir="/workspace",
            memory_sync_interval=10,  # seconds
            memory_sync_deletions="log_only",
        )
        task = asyncio.create_task(worker.run())
        loop = asyncio.get_running_loop()
        for signum in (signal.SIGINT, signal.SIGTERM):
            loop.add_signal_handler(signum, task.cancel)
        with contextlib.suppress(asyncio.CancelledError):
            await task


asyncio.run(main())
```